**Which `law-student` Command Fits the Task? A Decision Guide**

Claude for Legal, Anthropic's repository of legal plugins, includes `law-student`, a plugin for studying law. Pick a command by the situation you face.

**Class is tomorrow.** To get a case into your preferred format, use Case Briefer (`/law-student:case-brief`). If the worry is being called on, Cold Call Prep (`/law-student:cold-call-prep`) predicts the professor's questions and drills you on them before class.

**Notes are piling up.** Outline Builder (`/law-student:outline-builder`) builds or extends an outline in your format from class notes and the casebook. For memorization, Flashcard Drillmaster (`/law-student:flashcards`) generates flashcards or drills them using Leitner-style buckets.

**You want to be tested rather than told.** Socratic Drill Sergeant (`/law-student:socratic-drill`) asks, waits for your answer and pushes back. It does not give you the answer.

**A draft needs critique.** Two agents differ here. Legal Writing Critic (`/law-student:legal-writing`) offers structural feedback and never rewrites the draft. IRAC Grader (`/law-student:irac-practice`) grades an essay written in IRAC form (issue, rule, application, conclusion) on structure, issue-spotting, rules and analysis.

**A course exam is coming.** Exam Forecaster (`/law-student:exam-forecast`) analyzes past exams from the same professor and forecasts the likely emphases.

**The bar exam is the target.** Bar Prep Coach (`/law-student:bar-prep-questions`) gives jurisdiction-aware practice on the MBE (Multistate Bar Examination) and on essays, aimed at your weak subjects.

**The schedule itself is the problem.** Study Planner (`/law-student:study-plan`) sets out a long-term plan with scheduled sessions and adapts it to your session history.